`AwsBackend.fromEnv()` creates the backend for Claude Platform on AWS in the Anthropic Java SDK by reading `ANTHROPIC_AWS_WORKSPACE_ID` together with the AWS default region/credential chain. `AwsBackend.builder()` is the alternative way to create it. The class comes from `com.anthropic:anthropic-java-aws`, which is available in beta and is a different artifact from the Amazon Bedrock one, `com.anthropic:anthropic-java-bedrock`.

```java
AnthropicClient client = AnthropicOkHttpClient.builder()
    .backend(AwsBackend.fromEnv())
    .build();
```